**`CHANGELOG.md`: which copy and which entries**

`CHANGELOG.md` is read from the new archive when upgrading self-hosted Claude Managed Agents. The relevant entries are those for every release later than the one installed. They describe less common changes, and they are where to look for security fixes that call for replacing keys. Any upgrade procedure in the changelog is set aside in favor of the one in Anthropic's upgrade guide.